Two teams at a game studio, art and engineering, each built their own plugin collection by copying the same starter repository. An administrator added both through the Enterprise Admin Console, and a technical artist who should receive both finds only one in Claude Desktop.

The copies kept the same name. A plugin marketplace describes itself in a `marketplace.json` file that has a `name`, and Claude Desktop installs only one marketplace of each name. Each marketplace deployed to Claude Desktop 3P through the console should therefore have a different `name`.

The fix is in the repositories: one team edits `name` in its `marketplace.json` so that the two values differ, for example `studio-art` and `studio-engineering`. The check matters most when a user gets marketplaces from several permission policies, which are the console's per-group settings, and from the organization-wide list, since names can clash across those lists.